# Code Review or Claude Approvals: which one fits the need

Code Review and Claude Approvals both belong to Claude Ship and both act on GitHub pull requests, but they are separate agents with different jobs.

**You want each pull request reviewed automatically.** That is Code Review, which can review every pull request without someone requesting it.

**You want to set how many people must approve a change to a path, and where Claude may approve.** That is Claude Approvals. It reads a policy, a list of rules in `.claude/approvals.yml`, finds the rules that apply and counts approvals. You could require two people for billing code, and one person for test fixtures once Code Review passes. Approvals is in public beta for Claude organizations on Team and Enterprise plans and works on github.com, including GitHub Enterprise Cloud.

**You want to see or act on approval status in a pull request.** Approvals adds a check named **Claude Approvals**, whose title states what is still needed, and Claude explains the reasons in a comment. Beyond the check, there are comment commands for working with Approvals on the pull request.

**You want both.** Name the `claude/code_review` classifier in a rule for the changed files. Without it, automatic Code Reviews normally stop on pull requests whose changed files are each under a directory with a policy file.

**You need to know who pays.** When an Approvals policy starts a Code Review or a classifier run, the organization's usage credits are billed by tokens. A classifier is a model's judgment on a question about the change, such as its risk, and a rule's condition can read the answer.

**You are looking for permission prompts in a Claude Code session.** Those belong to Claude Code's permission configuration and not to Claude Approvals.